**Q: I'm new to Zoom's media streaming. Once the webhook arrives, what back-and-forth has to happen before media starts flowing?**

Zoom RTMS uses two WebSockets, a signaling socket and a media socket, and each message carries a numeric `msg_type`. The Zoom plugin for Claude gives this sequence:

1. Connect to the signaling WebSocket and send a handshake (`msg_type` 1).
2. Receive the handshake response (`msg_type` 2) and extract the media server URL from it.
3. Connect to the media WebSocket at that URL and send a handshake (`msg_type` 3).
4. Receive the media handshake response (`msg_type` 4).
5. Send Client Ready (`msg_type` 7).

The Client Ready message goes to the signaling socket, not to the media socket. Media data follows that step.